**Why an Opus 4.6 or Sonnet 4.6 session opens in auto mode**

An interactive Claude Code session running Claude Opus 4.6 or Sonnet 4.6 through Amazon Bedrock, Google Cloud's Agent Platform, Microsoft Foundry or Claude apps gateway, with no permission mode chosen, began starting in auto mode with release 2.1.328 on November 19, 2026. That release was the one that brought auto mode to those models there. On third-party providers, plan mode also began using auto mode and Bash prompts began offering it, as they do on newer models. To switch both off, use `disableAutoMode`.